pdf-lib, an MIT-licensed JavaScript library for creating and modifying PDF documents, is singled out for form filling in the pdf skill's REFERENCE.md, kept in Anthropic's anthropics/skills repository. The reference's claim is that pdf-lib "maintains form structure better than most alternatives." Its second tip for the same task is to pre-validate form fields before processing them.